**Delivering an MCP App's HTML to the host**

When a host asks a Model Context Protocol server for an MCP App's UI resource, the server answers with the bundled HTML. An async handler loads `dist/mcp-app.html` as utf-8 text and returns `contents` holding an entry with `uri`, `mimeType` and `text`. In TypeScript that handler is attached to the `McpServer` with `registerAppResource`.

```typescript
import {
  registerAppResource,
  RESOURCE_MIME_TYPE,
} from "@modelcontextprotocol/ext-apps/server";
import fs from "node:fs/promises";
import path from "node:path";

const resourceUri = "ui://get-time/mcp-app.html";

const handler = async () => {
  const html = await fs.readFile(
    path.join(import.meta.dirname, "dist", "mcp-app.html"),
    "utf-8",
  );
  return {
    contents: [{ uri: resourceUri, mimeType: RESOURCE_MIME_TYPE, text: html }],
  };
};

registerAppResource(
  server,
  resourceUri,
  resourceUri,
  { mimeType: RESOURCE_MIME_TYPE },
  handler,
);
```